**Terraform: a shell-and-files-only agent**

*Our Terraform-managed agent should get bash plus file reading and writing, nothing more. What's the HCL for Claude Managed Agents?*

Set the `tools` argument of the `anthropic_beta_agent` resource so the baseline is off and three tools are switched back on:

```hcl
tools = [
  {
    agent_toolset_20260401 = {
      default_config = { enabled = false }
      configs = [
        { bash = { enabled = true } },
        { read = { enabled = true } },
        { write = { enabled = true } },
      ]
    }
  },
]
```

`default_config` applies to every built-in tool, and each `configs` item overrides it for one tool. In this HCL the toolset and tool names appear as keys, where the JSON form uses `type` and `name` fields. `edit`, `glob`, `grep`, `web_fetch` and `web_search` stay disabled. Claude Managed Agents is in beta.